**Q: I keep hearing about Projects in Claude.ai, but I assumed learning it would mean sitting through some long course. Is there a quick official introduction?**

You don't need a long course. Claude Academy offers a tutorial named "Intro to Projects" that takes 7 minutes. It is about Claude.ai, and it teaches how the Projects feature can streamline your workflow with Claude so that your conversations become more organized and efficient. You can find it at https://academy.claude.com/tutorials/intro-to-projects.